An architect at a design studio is getting a new laptop and wants her Claude Desktop history to come along: chats, Cowork tasks and Code sessions. The studio runs a third-party (3P) deployment, and the IT generalist was about to hunt for app folders to copy onto a USB drive.

A supported route exists. Claude Desktop v1.32352.0 (2026-08-17) added the 3P setting `claudeAiImport.exportEnabled`, which is off by default. It works only when two keys are both `true`:

- `claudeAiImport.enabled`
- `claudeAiImport.exportEnabled`

Once the generalist has set both, the architect opens Settings > Import & export on the old laptop and exports that computer's chats, Cowork tasks and Code sessions as a zip. Another Claude Desktop install, here the one on the new laptop, can import that zip.